Getting Claude Haiku 5.5 to think before it calls a tool requires leaving the call unforced. Requests that force one, by naming a specific tool or by choosing `any`, receive a response that opens with the tool call and has no thinking ahead of it. The alternative has two parts: prompt text that says when to use the tool, and `tool_choice: {"type": "auto"}` in the request.